Tyler Phillips, AI Product Lead at the sales platform Apollo, set out his view of AI in sales in Anthropic's customer story: "I believe in human plus AI versus replacing humans." He added, "We're creating a cohesive end-to-end experience where Claude acts as your teammate." Apollo described its next frontier as building an agentic system, one that can execute actions through Apollo's APIs, answer product questions and guide users through complex workflows.